The Kpler MCP connector, a Claude marketplace plugin with read-only access to Kpler's maritime and commodities intelligence, has a group of cargo and trade tools. The group includes `kpler_get_cargo_fleet_metrics`, `kpler_get_fleet_metrics_vessels`, `kpler_get_flows`, `kpler_get_lng_diversions`, `kpler_get_port_calls_v1`, and `kpler_get_trades`. These tools retrieve data for Claude and cannot change anything in Kpler's systems.